**When I end an async tool call early, is the `failed` result the only block that the message needs?**

Not always. Look at the last Claude response in `messages`. If it has a `tool_use` block with no result yet, the message that carries your `failed` result must answer that block too. The typical case is a held wait call: Claude called the `wait` tool and your application hasn't replied yet. The recommended answer for it is `A result arrived.`

One case follows different rules. If the unanswered call in the last response is a server tool call or an MCP connector call, the Claude API's separate rules for requests with server tools apply, so follow those for that request.